**Q: My MCP server needs a client feature to finish a request, but the client didn't list it. It did declare it on an earlier call, so can I just go ahead?**

You cannot. In SEP-2575 (a Final Model Context Protocol proposal created 2025-06-18), clients declare capabilities on every request in `clientCapabilities`, and servers MUST NOT infer them from prior requests. A server MUST NOT rely on a capability that the client has not declared. When processing depends on an undeclared capability, the server MUST return a JSON-RPC error that specifies what is missing. Over HTTP, that response MUST carry the status `400 Bad Request`. Post-finalization changes are not reflected in the SEP, so verify against the current MCP specification.